**Which value goes in the URL?**

Mei, an IT administrator at a museum, wants to permanently retire the Claude API key behind an old audio-guide prototype. She has two things written down for it, the label "Developer Key" and a string starting with `apikey_`, and isn't sure which one the request expects.

Revoke API Key, a beta organization endpoint of the Claude API, takes exactly one path parameter: `api_key_id`, a string holding the ID of the key to revoke. An example ID looks like `apikey_01BcDeFgHjKmNpQrStUvWxYz`, so Mei uses her `apikey_` string and not the key's name. With that example ID, the request line reads:

```
POST /v1/organizations/api_keys/apikey_01BcDeFgHjKmNpQrStUvWxYz/revoke
```

Since the ID alone decides which key is turned off, and revoking can't be undone, she compares it character by character with her notes before sending.